A front-end engineer maintains a support portal in which agents open and close a video panel all day. She is preparing an update and wants to know what must be tidied when the panel closes and what to check before she ships.

The Zoom plugin for Claude answers both in step 5 of its Meeting SDK Web 5-Minute Preflight Runbook, titled "Confirm Cleanup + Upgrade Posture". For cleanup, a Zoom Meeting SDK Web app should leave the meeting and release SDK resources cleanly, and it should remove listeners and subscriptions during component or app teardown. For upgrades, the runbook says: "Re-check quarterly version enforcement windows before release updates."

The engineer confirms that closing the panel leaves the meeting, releases resources and detaches every listener and subscription. She then looks again at the quarterly version enforcement windows before releasing.